A sales assistant already talks to a CRM through the MCP connector using the beta header `mcp-client-2025-11-20`. The team wants to attach more servers mid-conversation, and their engineer asks two things: whether to send the old header next to the new one, and where the new one works.

The header for this is `mcp-client-2026-09-15`. It includes `mcp-client-2025-11-20` and is sent in its place, so the engineer swaps one value for the other. It is available on the Claude API and on Claude Models on Google Cloud (Anthropic managed), which tells the team which deployments can use it.

To add a server by value, they pair it with `inline-tools-2026-09-15`. Together the two betas let a `tool_addition` block in a `role: "system"` message carry an `mcp_toolset` as its `definition`, with connection details kept in `mcp_servers`.